Updates keep arriving for plugins installed from Claude Code's deprecated marketplace in `anthropics/claude-code`, since they now come from the `claude-plugins-official` repository. Unless you have `ralph-wiggum` (renamed `ralph-loop`) or `claude-opus-4-5-migration` (retired), there is nothing to uninstall, and both the installed plugins and the marketplace can be left in place. The deprecated marketplace this applies to is named `claude-code-plugins`.